Sometimes one conversation with Claude should stand apart, such as a chat in a project that should neither draw on the project's memory nor save anything to it. This can be set per chat, whether or not the chat belongs to a project. Timing matters: before sending the first message, open the "+" menu and switch off "Memory."